**Who can give a user group its own plugin availability on Claude Enterprise**

Choosing a plugin's availability for one user group in a Claude Enterprise organization is open to Owners and Primary Owners. A member with a custom role can do it as well, but permission to manage libraries isn't enough on its own. The role has to combine two settings: **Can manage** for **Libraries** and **Can view** for **Identity & Access**.